`CLAUDE_CODE_DISABLE_FAST_MODE` is an environment variable that turns Claude Code's fast mode off for one session. Fast mode is the option for interactive work that gives speed at a higher cost per token. The variable acts as a per-session override of the `fastMode` settings key, and it wins: a `fastMode` value of `true` in a settings file can't turn fast mode back on in a session where the variable has disabled it.